**Telling pasted text from typed text, and built-in commands from the rest**

An app built on the TypeScript Claude Agent SDK can keep what a user pasted separate from what the user typed. Since version 0.3.277, the pasted text has its own place on `SDKUserMessage`, a field named `pasted_content`, and it comes after the typed prompt. Hosts that want to know which slash commands are part of Claude Code itself got a marker in that release too: such commands have the optional `builtin` field set on their `SlashCommand` entry.